**Q: Called `tasks/update` on an MCP task. No task object in the response. Bug?**

No, that is the design in SEP-2663, the MCP Tasks Extension proposal created 2026-04-27. `tasks/update` answers with an acknowledgment only and does not embed a `Task`, the object that carries status, pending server-to-client requests and the final result or error. To see the state after your update, call `tasks/get`. Anything the server could have returned is available there, and embedding a `Task` in the update response would bring back the non-idempotency the design avoids.

The price is one additional round trip for each round of input, and you pay it only when the task actually needs something from the client. SEP-2663 is a Final historical record, and the current MCP specification governs.